**I assume a green check in the Probe result column of the On-Call Kit's STACK.md means everything about that connection was tested. Correct?**

Not quite. In the `STACK.md` template of Anthropic's On-Call Kit (anthropics/oncall-kit), the Probe result column records what `oncall-setup` verified for each binding of a capability to a tool, and it also notes what was left untested. Two placeholder examples in the template show a check mark alongside an explicit omission. For `pager`:

```
{{✅ read last 5 incidents; NOT tested: creating pages}}
```

For `flags`:

```
{{✅ read flag states + change history; NOT tested: writes (none permitted)}}
```

In the first, reading incidents was confirmed but page creation was not tried. In the second, writes were skipped because the kit permits none. Read the whole cell, since the check covers only the actions it names.